**Q: Opus 4.6 in Figma Make: what's Figma's verdict?**

Loredana Crisan, Chief Design Officer at Figma, gave her assessment in Anthropic's Figma case study. She said, "Claude Opus 4.6 generates complex, interactive apps and prototypes in Figma Make with an impressive creative range." Crisan also said the model "translates detailed designs and multi-layered tasks into code on the first try," which in her view makes it a powerful starting point for teams to explore and build ideas. Figma Make is Figma's product for creating interactive prototypes or apps from descriptions or existing Figma designs.